**When someone types `/pdf-processing` in my agent, I assumed I pass that text to the model so it can call my activation tool. Is that how Agent Skills works?**

No, the model doesn't need to act at all. With user-explicit activation of Agent Skills, the harness, meaning your application code around the model, intercepts the command, looks up the skill, and injects its content into the conversation. The model simply receives the skill's instructions, with no tool call or file read of its own to activate it.

Since users have to know which skills exist before they can invoke one, you can also add an autocomplete widget that lists the available skills while they type. That makes direct activation discoverable.